A product owner at a university is rebuilding course registration from scratch with new rules, so the old system can't simply be the reference for correctness.

Anthropic's guide "How to prepare for AI-driven code modernization projects" calls this a reimagine modernization: a greenfield rebuild on a new architecture with modified behavior. It is the hardest case for the certificate, the conditions every change must meet, which here is anchored in a behavioral spec. A spec is less objective than an existing system to diff against, so more model judgment is involved and outcomes can be more variable.

The certificate leans on tests written from the spec, independent adversarial reviews by Claude that check each change against the spec, and differential checks where the new system keeps the old one's behavior. She should expect to revise it as the spec is clarified, since gaps in the spec show up there first.